**Two unhealthy answers that call for different steps**

A small team prototyping a podcast transcript indexer treats every bad health report the same way: restart and hope. They run self-hosted Claude Managed Agents with Docker Compose, the development setup, and the server's readiness check actually tells them where to look.

An answer that stays `degraded` may mean the server is calling itself. That happens when `docker compose up` ran in a terminal where `ANTHROPIC_BASE_URL` was `http://127.0.0.1:8400`, and running `docker compose up -d` where the variable isn't set fixes it. If that wasn't the cause, the server log shows what failed:

```bash
docker compose logs -f cma-server
```

A `not_ready` answer carries its own clue: a check in the state `failed`. A failed `upstream` check means the Claude API rejected the Claude API key. A failed `database` check means a rejected login or a broken open connection.